Whether a user can work with SharePoint lists and HTML pages, OneNote, sharing links, or coworker contact details in people search is the admin's decision in organizations running Claude Desktop on third-party (3P), the version that routes inference through the organization's own provider. These capabilities were announced on Dec 10, 2026 for the built-in Microsoft 365 connector. The admin makes the selection through that connector's scope setting.